Nine initial partners across Japan and Korea made up the first group of companies authorized to resell Claude under a dedicated Anthropic program. Anthropic chose those two countries for the launch and described the arrangement as a way for businesses to buy Claude through local partners. The program it announced is the reseller program for the Claude Partner Network, Anthropic's network for partners building a Claude practice.